**`CLAUDE.md` for Claude Tag sessions**

A `CLAUDE.md` file at a repository's root tells Claude Tag (Claude in Slack) that repo's conventions and setup, such as file layout, PR labels and dependencies to install. Anyone with write access to the repo can edit it, and it reaches any session working in that repo, from any channel. Sessions run in a sandbox with a standard set of preinstalled tools. If the repo needs more, like a language runtime or a database client, list the install commands in `CLAUDE.md`, and Claude runs them when its work needs them.